`client.messages.create` runs twice in a Python tool call with adaptive thinking on the Claude API. Claude Opus 5.6 calls the tool in the first request and might think beforehand. The second request repeats the settings and adds the assistant content and tool results; the answer is in its `text` blocks.

```python
import anthropic

client = anthropic.Anthropic()

weather_tool = {
    "name": "get_weather",
    "description": "Get the current weather for a location.",
    "input_schema": {
        "type": "object",
        "properties": {"location": {"type": "string", "description": "The city name."}},
        "required": ["location"],
    },
}

response = client.messages.create(
    model="claude-opus-5-6",
    max_tokens=16000,
    thinking={"type": "adaptive", "display": "summarized"},
    tools=[weather_tool],
    messages=[{"role": "user", "content": "What's the weather in Paris?"}],
)

tool_results = [
    {
        "type": "tool_result",
        "tool_use_id": block.id,
        "content": "Current temperature: 72°F",
    }
    for block in response.content
    if block.type == "tool_use"
]

continuation = client.messages.create(
    model="claude-opus-5-6",
    max_tokens=16000,
    thinking={"type": "adaptive", "display": "summarized"},
    tools=[weather_tool],
    messages=[
        {"role": "user", "content": "What's the weather in Paris?"},
        {"role": "assistant", "content": response.content},
        {"role": "user", "content": tool_results},
    ],
)

for block in continuation.content:
    if block.type == "text":
        print(block.text)
```